**Untrusted output: what the term covers in async tools**

Untrusted output, in an application using async tools on the Claude Messages API, means all tool output. It includes a call's first result, its late result (the one sent once the work finishes), and whatever any other tool returns while a call is running. All of it should travel inside `tool_result` blocks. `system` prompts and plain user `text` blocks are the wrong containers for it.